# Handoff Checklist: Dividing Claude API Federation Between SPIRE Operators and Console Administrators

Two groups often share this job: the people who operate SPIRE, the open-source reference implementation of the SPIFFE workload identity standard, and the people who administer the Anthropic organization. The checklist assumes that SPIRE already runs with its OIDC Discovery Provider, and that the goal is Workload Identity Federation (WIF) to the Claude API.

## Before assigning work

Confirm where the workload runs. A Kubernetes pod, a virtual machine and a bare-metal host all qualify, as long as SPIRE Agent runs there. If the target is a Kubernetes cluster without SPIRE and the team prefers the cluster's native projected service-account tokens, close this ticket and use WIF with Kubernetes.

## SPIRE operators

- [ ] Set the `jwt_issuer` server setting so that it matches the discovery URL.
- [ ] Create a registration entry for the workload that calls the Claude API.
- [ ] Give the workload a way to fetch a JWT-SVID, the signed JWT holding its identity, with the Anthropic audience `https://api.anthropic.com`.
- [ ] Send the discovery URL and the workload's SPIFFE ID to the Console administrator.

## Console administrator

- [ ] Verify that you have permission in the Claude Console to create service accounts, federation issuers and federation rules for the organization.
- [ ] Register the discovery URL as a federation issuer.
- [ ] Write a federation rule that matches the workload's SPIFFE ID.

## Workload owner

- [ ] Have the workload present its JWT-SVID to Anthropic's token-exchange endpoint.